To learn which contractors have yet to meet one particular onboarding requirement, say a background check, a W-9 or a certificate of insurance, a user of the Wingspan plugin for Claude supplies that requirement's name. The result is a list of the contractors for whom it remains open. The component that takes the name and produces the list is called outstanding.